**Everything between your code and Claude Sonnet 5.6**

A request passes through several layers before it reaches the model, and changing one string in the code does not show that each layer is ready. An SDK, a gateway if there is one, a platform, a deployment, and a region all need to support Claude Sonnet 5.6. Where the stack includes LiteLLM, streamed thinking summaries, or a client that sits waiting for text, it also needs visible progress and protection against timeouts. The support check is paired with the first migration step, updating the model ID to `claude-sonnet-5-6`.